**Need a Python snippet: short feedback summaries, minimal wait, Claude API. What do I send?**

Call Claude Haiku 5.5 with effort set to `low`, its cheapest and fastest level:

```python
client = anthropic.Anthropic()

message = client.messages.create(
    model="claude-haiku-5-5",
    max_tokens=1024,
    output_config={"effort": "low"},
    messages=[
        {
            "role": "user",
            "content": "Summarize this customer feedback in 2 sentences: [feedback text]",
        }
    ],
)
print(next(block.text for block in message.content if block.type == "text"))
```

Replace `[feedback text]` with the customer's comment. Effort, the main control for speed and cost on Claude Haiku 5.5, is passed through `output_config`. The `max_tokens` value of 1024 leaves room for thinking. On the last line, the code walks the blocks in `message.content`, takes the first one whose type is `"text"`, and prints its text.